**Q: We have a process with many steps that touches several MCP servers, and we want Claude to run it the same way every time. What type of skill fits, and is there one to study?**

That is a workflow automation skill, in the terms of Anthropic's "The Complete Guide to Building Skills for Claude." The category covers multi-step processes that benefit from consistent methodology, including coordination across multiple MCP servers. Its key techniques are a step-by-step workflow with validation gates, templates for common structures, built-in review and improvement suggestions, and iterative refinement loops.

For a real example, look at the skill-creator skill. It is an interactive guide for creating new skills that walks the user through use case definition, frontmatter generation, instruction writing and validation.